The advisor tool is a feature of the Claude Platform that Anthropic introduced in beta on April 9, 2026. It implements what Anthropic calls the "advisor strategy", in which Sonnet or Haiku carries out a task as the executor and consults Opus as an advisor when it needs guidance. According to Anthropic, the tool makes adopting that strategy a one-line change in an API call.